Quick experimentation and easy customer feedback on a feature's usefulness are the reasons Anthropic's case study gives for why Otter builds many new features of its AI Meeting Assistant with Claude. The same study explains what made deployment across a whole enterprise feasible for Otter. It points to two factors working together, the technical capabilities of Claude and its competitive pricing.